**Q: I thought looping over `query()` in the Claude Agent SDK would hand me one reply and stop. Why do I get so many items, and when does it quit?**

The loop covers Claude's whole working process, not a single reply. It stays open while Claude thinks, calls tools, looks at what the tools returned and chooses its next move. Every pass through your `async for` (Python) or `for await` (TypeScript) delivers one message, which can be Claude's reasoning, a tool call, a tool result or the final outcome. The iteration stops in one of two cases: Claude completes the task, or it runs into an error.